**Q: Before I block out my calendar: how often does the MCP Financial Services Interest Group meet, for how long, and is that schedule fixed?**

Plan for one meeting a month, lasting up to 60 minutes. That is the initial cadence of the Financial Services Interest Group (FSIG) in the Model Context Protocol (MCP) community, and it can change. The group's Facilitators may revisit the cadence if more frequent meetings are warranted. Three things can justify that: recurring topics, sustained interest, or the volume of proposed agenda items. For example, if the agenda thread in the `#financial-services-ig` Discord channel regularly draws many proposed items, the Facilitators may consider meeting more often. Calendar entries are published at least seven days ahead, so you can see upcoming dates there.